At an architecture firm, Tomasz has a function that fetches the text of a building code section by its identifier. He wants an agent on the Claude API to be able to request those sections while it reads a report, and he needs to know how to write the declaration.

He declares the function as a tool, a function that Claude can ask his code to run. The definition is JSON:

```json
{
  "name": "lookup_building_code",
  "description": "Look up a specific building code section by its identifier. Returns the full text of that code section.",
  "input_schema": {
    "type": "object",
    "properties": {
      "section": {
        "type": "string",
        "description": "The building code section to look up"
      }
    },
    "required": ["section"]
  }
}
```

The `name` is how Claude refers to the tool. The `description` states both what it does and what it returns. The `input_schema` is an object with one string property, `section`, which carries its own description and is listed under `required`. Tomasz puts this object in the request's `tools` array.